**Skill-creator's rule on testing scripts**

The skill-creator skill, found in the financial-analysis plugin of Anthropic's financial-services repository, requires that scripts added to a skill be tested by actually running them. The test confirms that there are no bugs and that the output matches what is expected. One allowance applies: if there are many similar scripts, only a representative sample needs to be tested. The stated aim is confidence that they all work, balanced against time to completion.